The comps-analysis skill in Anthropic's anthropics/financial-services repository requires that every derived value in a comparable company analysis, whether a margin, multiple or statistic, be an Excel formula referencing input cells and never a pre-computed number pasted in. Its reason is that the spreadsheet model must update automatically when an input changes. In Python with openpyxl, the rule looks like this:

```python
cell.value = "=E7/C7"  # formula string: required
cell.value = 0.687     # computed result: not allowed
```

The skill calls a hardcoded margin "a silent bug waiting to happen".